**Three traps when looking up your normal retention**

To put workspace retention back correctly after a self-hosted Claude Managed Agents restore, you need the right number on record before zeroing it. Older release files mislead during a rollback, so consult the newer `.env` or `helm get values <release> --namespace <namespace>` per release of the sandbox chart. A `0` may be a leftover from an earlier pause, rollback, or restore, in which case the prior value is the one to keep. An untraceable value is recorded as `0`, except when it's certain none was ever set. The settings concerned are `CMA_SANDBOX_WORKSPACE_KEEP` and `dispatcher.retentionDays`.